A drone-survey firm processes flights through three programs: an upload service in Go, a desktop planner in C# and an image-tiling tool in Rust. The team lead wants any of them to be able to start an autonomous helper that writes and runs small conversion scripts.

That helper is a job for Claude Managed Agents (beta), where an agent works inside a sandbox and reports back through events. Each project first needs the Anthropic SDK for its language.

Go uses a module path that ends in `/v2`:

```bash
go get github.com/anthropics/anthropic-sdk-go/v2
```

C# uses the package named `Anthropic`, with a capital A:

```bash
dotnet add package Anthropic
```

Rust takes two commands. The first adds the `anthropic` crate, and the second adds `tokio` with the `macros` and `rt-multi-thread` features turned on:

```bash
cargo add anthropic
cargo add tokio --features macros,rt-multi-thread
```